Kenji's document-processing agent on Amazon Bedrock stopped partway through a batch because it hit its spending limit. His plan is to raise the limit and then send a "please continue" message to wake the agent up.

The second step is unnecessary. With Claude Managed Agents on Amazon Bedrock (beta), changing `budget`, the session's enforced spend ceiling, through Update Session (`POST /anthropic/v1/sessions/{session_id}`) restarts the work that the budget stopped. The client sends no new event.

Kenji can send a replacement budget object whose `max_list_cost` is above the list cost already consumed; a value at or below that amount fails with a 400 error, as does any budget object if the session has used a model without a list price. He could also remove the ceiling with `"budget": null`, though a removed budget cannot be re-added. He should make the change only when he is ready for the work to resume.